The Chameleon Control connector is one of the three components of the Chameleon Control plugin for Claude, and it shares the plugin's name. It connects to ai.chameleon-smarthome.com. The plugin that contains it is read-only and lets users ask Claude about the buildings, apartments and controllers they manage in Chameleon Admin.